**How to join a meeting from React Native with the Zoom plugin's example**

The Zoom plugin is a partner-built Claude plugin for planning, building and debugging Zoom integrations, and it lives in the anthropics/knowledge-work-plugins GitHub repository. Among its Zoom Meeting SDK material is a React Native example called "Join Meeting Pattern". Following it takes three steps.

1. Import `useZoom` from the package `@zoom/meetingsdk-react-native`.
2. Call `useZoom()` and keep the result in a constant named `zoom`. This is the SDK object that you work with next.
3. Await `zoom.joinMeeting`, passing a single object that describes who is joining and which meeting.

Put together, the example reads:

```tsx
import { useZoom } from '@zoom/meetingsdk-react-native';

const zoom = useZoom();

await zoom.joinMeeting({
  userName: 'participant-name',
  meetingNumber: '123456789',
  password: 'meeting-password',
  userType: 1,
});
```

Four fields appear in the object. The values given for `userName`, `meetingNumber` and `password` are placeholders, so swap in the real participant name, meeting number and meeting password. Note that the meeting number is written in quotes, as a string rather than a numeric literal. The fourth field, `userType`, is set to `1`.

Before running the call, check two of those fields in particular. The plugin's notes say that wrapper validation, meaning the checks that the React Native wrapper package applies to the call, requires both `meetingNumber` and `userName`. Fill in both whenever you adapt this pattern.